**Reading `"41280.000000"` as dollars**

The value `"41280.000000"` in a Claude cost report means $412.80 USD. It counts cents, carries six digits after the decimal point, and arrives as a string, so a dashboard has to parse it and divide by 100 before showing dollars. This format applies to both money fields on the cost endpoint of the Usage and Cost Analytics API (beta) on Claude Platform: `amount`, the cost after discounts and before credits, and `list_amount`, the cost at list prices.